**Could someone paste a full example of the message an MCP server sends when a subscribed file changes? I learn better from real JSON.**

This is a `notifications/resources/updated` message under the Model Context Protocol (MCP) 2026-07-28 specification:

```json
{
  "jsonrpc": "2.0",
  "method": "notifications/resources/updated",
  "params": {
    "_meta": {
      "io.modelcontextprotocol/subscriptionId": "listen-1"
    },
    "uri": "file:///project/src/main.rs"
  }
}
```

The `uri` names the resource that changed and may need to be read again, here `file:///project/src/main.rs`. It might be a sub-resource of the one the client subscribed to. The `_meta` entry ties the message to the subscription `listen-1`. A server sends this only for resources the client opted in to through the `resourceSubscriptions` field of a `subscriptions/listen` request.